People who lack write access to a repository can still be the authors of PR titles, descriptions, comments and branch names. For that reason, a workflow prompt is better built from numbers alone, such as `${{ github.event.pull_request.number }}` or `${{ github.event.issue.number }}`, than from text values like `${{ github.event.pull_request.body }}` or `${{ github.event.comment.body }}`. Claude can then read the remaining details through its tools. This recommendation, which applies especially to public repositories, comes from the custom automations documentation of Claude Code Action and concerns its `prompt` input.